**The `claude/` branch prefix**

`claude/` is the prefix of the branch that Claude pushes its work to during a run of a Claude Code cloud scheduled task. Cloud scheduled tasks, formerly routines, are saved configurations of a prompt, repositories and connectors that run automatically; they are in research preview. The prefix is a default rather than a fixed limit: if the task's prompt directs Claude to push to another branch, the work goes to that branch instead.